Grace manages a regional call center and likes a demo her engineer showed her. She asks whether it can handle live customer traffic next week and who answers if something breaks. The demo is the Claude Customer Support Agent quickstart from the anthropics/claude-quickstarts repository.

Its README answers both questions. It calls the project a prototype provided on an "as-is" basis, in pre-release, beta or trial form. It says the project is not intended for production use, may not be suitable for production or mission-critical environments, and may contain bugs, errors or inconsistencies.

On responsibility, the README provides no warranties or guarantees, expressed or implied. It states that support may be limited or unavailable, that use is at one's own risk, and that the developers are not responsible for issues, data loss or damages resulting from use. Users are encouraged to report issues or give feedback to improve future versions.